Suppose a colleague changes the Microsoft Entra federation issuer in the Claude Console months after an Azure workload was connected to the Claude API. If the issuer URL was the only thing naming your tenant, the tenant restriction in your Workload Identity Federation setup now depends entirely on that edit. A second tenant check inside the federation rule, the record that matches token claims, protects against this kind of drift. You get it by setting `claims.tid` in the rule's `match` block to your tenant ID.